Adaptive thinking is a Claude Platform feature with its own documentation page, separate from the one for extended thinking. It works together with effort levels, the settings of the Claude API effort parameter that trade cost against quality. Its page covers setup, those effort levels, and usage examples written for Claude Opus 5.6.